A research coordinator is leaving a hospital foundation on Friday. The IT lead's checklist says to remove her from the Claude Enterprise organization and have her sign out of Claude Desktop, and he assumed those two steps would clear her Cowork work from the MacBook.

Neither step does. Cowork (local mode), meaning Cowork sessions that run locally in Claude Desktop, stores task data on the member's computer, and in an organization set up with the HIPAA configuration, securing and deleting that data is the organization's responsibility. Removing a member from the organization leaves the Cowork data in place, and so does signing out. After a member signs out, Claude Desktop's automatic cleanup of inactive tasks doesn't remove their tasks either.

To remove all of it, he can wipe the computer with the foundation's device management tool, so he adds that wipe to the offboarding checklist.